Quoting a price, a limit, a parameter or the availability of a Claude API speedup such as fast mode requires looking it up first, on that feature's current documentation page. Dollar amounts likewise wait until the current pricing page has been read. Sometimes the lookup fails and nothing verified is at hand. Candidate latency changes can still be ranked against each other in that situation, without figures, through relative sizing: largest, medium or small.